**First time writing pass/fail criteria for a Claude eval. How do I know a criterion is tight enough?**

Picture two independent domain experts looking at the same output. Would they agree on pass versus fail? If so, the success criterion is unambiguous. If they could reasonably disagree, it needs work.

"Write a *good* summary" is a criterion that fails this test, because two competent reviewers can hold different ideas of what good means. When a case allows that kind of disagreement, its scores reflect the grader's opinion as much as the model's capability, and a change in score becomes hard to attribute to the model. Rework the criterion until both imagined experts would reach the same verdict from the output alone.